**Wasn't April 2025 the first time Claude could connect to any Google app?**

It was not the first. Claude already integrated with Google Docs, and the Google Workspace integration that Anthropic announced on April 15, 2025 added Gmail and Calendar to it. According to Anthropic, once Google Workspace is connected, Claude can securely search emails, review documents and see calendar commitments. The practical change is that the user no longer needs to upload files by hand or keep repeating context about their work and schedule, since Claude can find that information in the connected account.